`quote-build`, the quoting skill in Anthropic's Claude for Manufacturing plugin, assembles the cost of a quote from seven lines. In the order its cost buildup reference lists them, they are material, labor, machine and burden, setup, outside processing, tooling, and margin. Each of the seven carries its own source and its own assumption, so an estimator can see how the total was derived.